**Do I have to spin up a second organization to test Linked billing?**

*Solo developer here. I figured an app can't be linked to its own owner.*

It can, until the app is live. A test user of a Linked billing app (beta, Claude Platform) links an organization in which they have the Admin or Billing role, and before the app goes live, the organization that owns the app qualifies. The requests you bill to it are charged as real usage.

One caveat applies if Anthropic has limited your organization to billing customers. In that case, a link to the owning organization works only in the **Testing** status, and after you publish, requests billed through it get `linked_billing_required`.